**So the MindMeister MCP server can read my workspace straight away, without me approving anything?**

No, authorization comes first. The MindMeister MCP server is the connection between a user's MindMeister workspace and their AI assistant, such as Claude with the MindMeister plugin from the Claude marketplace. MindMeister introduces the assistant's abilities with the words "Once authorized," so building, searching, converting, sharing and exporting maps all depend on that step. Until the assistant has been authorized, it cannot work with the workspace. After authorization, it can act on the MindMeister workspace through the tools that the server provides.